While planning a Claude Enterprise rollout for a furniture retailer, Luis adds a task to his checklist: create an encryption key before launch. He believes that the staff's conversations will go unencrypted unless the company supplies one.

That task isn't required. Anthropic provides default encryption, and supplying a key is a choice. The feature Luis has in mind is the customer-managed encryption key (CMEK), a key that an organization provisions in its own AWS KMS, Google Cloud KMS, or Azure Key Vault for Anthropic to use on certain data in Claude. CMEK is optional. An eligible organization on an Enterprise plan or the Claude Platform can enable it in place of Anthropic's default encryption, and one that doesn't enable it stays with the default. Before choosing it, Luis should know that CMEK has limitations and disables or changes some things in Claude.